"Organizing its thoughts" is a status that Claude may occasionally show during long conversations. It indicates that automatic context management is working. That feature summarizes earlier messages when the chat approaches the limit of the context window, the amount of information Claude can work with in a single chat, so that the conversation can continue. It applies to users who have code execution enabled.